**Q: I'm fairly new to Claude Code. A colleague's old screenshot says "session limit", but my usage message says "5-hour limit". I'm guessing these are the same thing under two names?**

They are. Claude Code 2.1.312 changed usage limit messages to call the 5-hour window the "5-hour limit" instead of the "session limit", so your colleague's screenshot shows the earlier wording for the same window. The VS Code extension changed in that release as well. It now says "5-hour limit" too, and it shows usage limit resets as a clock time, for example "Resets at 3:10 PM".